**Cache diagnostics wants a previous message ID. What do I send on the very first request?**

Send null. On the first turn of a conversation with the Claude API, put `"previous_message_id": null` inside the `diagnostics` object. This opts the request in to cache diagnostics, the feature that explains prompt cache misses by comparing consecutive requests, even though no prior message exists to compare against yet. The Python SDK equivalent is `diagnostics={"previous_message_id": None}`.

From the second turn onward, replace null with the `id` of the response you just received. If the first Python response is stored in `r1`, the second call uses `diagnostics={"previous_message_id": r1.id}`, and every later turn does the same with the response immediately before it.